An online furniture shop wants short descriptions for its whole catalog, and the developer must estimate the bill before starting. She expects about 10 million tokens going in and 2 million coming out, and no shopper is waiting on the results.

Claude Haiku 4.5 costs $1 per million input tokens and $5 per million output tokens (written $1 / MTok and $5 / MTok). At those base rates, her job comes to $10 for input plus $10 for output, $20 in total.

The Batch API gives a 50% discount on both input and output for Claude Haiku 4.5. Submitting the catalog that way halves each part, to $5 for input and $5 for output, so her estimate drops to $10.